**MCP result storage versus what the model reads**

MCP result storage on a self-hosted Claude Managed Agents server holds up to 8 MiB of what a Model Context Protocol (MCP) tool returns. MCP tools are the ones agents use to read or update data in other systems. The stored amount and the amount that the model reads can differ, because long results are shortened. A result can therefore sit in storage on your server while the model might have read only a part of it. Responses above 8 MiB are refused altogether.